Eight hundred lines of rules on sonnets, haiku forms, citation style and grading rubrics now sit in the single file that guides Claude inside a creative-writing tutoring app. A student asking about rhyme causes the entire file to be loaded.

The file is the `SKILL.md` of an Agent Skill, a folder of instructions and resources that Claude reads on demand. For optimal performance its body should stay under 500 lines, because once loaded, every token competes with conversation history and other context. Content past that point should be split into separate files using progressive disclosure, meaning Claude loads only the files that a task requires.

The developer keeps an overview in `SKILL.md` and points from it to `reference/poetry.md`, `reference/citations.md` and `reference/rubrics.md`. A rhyme question then leads Claude to read the poetry file alone, while the other two consume no context tokens until they are needed.